**Following an agent's work as it happens**

After sending a long audit request, Aisha, a data scientist, stares at an empty notebook cell with no idea whether her agent is reading files, running commands or finished.

Claude Managed Agents (beta) exposes a session's activity as an event stream, which the Anthropic Python SDK opens with `client.beta.sessions.events.stream`. Three event types cover her need. `agent.tool_use` reports a tool's `name` and its `input`, where she looks for `file_path` or `command`. `agent.message` carries text blocks in `content`. `session.status_idle` has a `stop_reason.type` and is her cue to leave the loop.

```python
BETAS = ["managed-agents-2026-04-01"]

with client.beta.sessions.events.stream(session.id, betas=BETAS) as stream:
    for ev in stream:
        if ev.type == "agent.tool_use":
            target = ev.input.get("file_path") or ev.input.get("command") or ""
            print(f"[{ev.name}] {str(target)[:100]}")
        elif ev.type == "agent.message":
            print("".join(b.text for b in ev.content if b.type == "text"), end="")
        elif ev.type == "session.status_idle":
            print(f"\n[idle] stop_reason={ev.stop_reason.type}")
            break
```

In this code, `client` is `anthropic.Anthropic()` and `session` is her existing session.